**`get_meeting_assets` (Zoom MCP server)**

`get_meeting_assets` takes a `meetingId`, either a meeting ID or a UUID, and returns a bundle of assets linked to that Zoom meeting.

```text
get_meeting_assets
  meetingId: "MEETING_ID_OR_UUID"
```

According to the zoom-mcp skill in the partner-built Zoom plugin for Claude, the bundle can include AI summary or recap-linked content, recording references, linked documents, and whiteboard links. The skill warns against hardcoding exact field names without first checking a current live response.